On one morning's run, a site reliability engineer named Olu sees a security check on his Claude organization come back with no value. The request itself succeeded with a 200, and nobody remembers changing anything.

He is calling the Compliance API endpoint `GET /v1/compliance/organizations/{organization_id}/security_posture`, and the control's `status` is `not_evaluated`. This means that the setting behind the control could not be read, or that another setting, one that decides whether the control applies, could not be read. While a control has this status, its `current_value` and `attestation` are null.

Olu should log it as unread instead of passed or failed; the `descriptive` rating, meaning not rated, includes controls that could not be read. The status differs from `not_applicable`, where the control does not apply to the organization. It also differs from a 503 with `posture_evaluation_failed`, where the evaluation could not be completed.